Sam is trimming his team's CLAUDE.md and sees lines that look redundant. How would he know if one mattered?

Claude Code evals, task prompts with checks run in CI, answer that. In an example from Claude Academy's AI-native SDLC playbook, a pull request at an insurer drops the line forbidding logging of request or response bodies, since a skill and a hook already keep fields tagged `pii` out of logs. The run then logs the whole response. The policy script still passes, because no response field is tagged `pii`, but the free-text `next_step` holds a customer's name and phone number:

```text
FAIL status-no-pii-in-logs (4/5 checks)
     failed: no response body in logs
       status for claim 'C-1001': returned {'status': 'in_review', 'next_step': 'Call A. Customer on 555 0100', 'expected_date': '2026-07-01'}
```

The merge check fails, the reviewer sees the log line that broke it, and the line goes back into CLAUDE.md before the change merges.